**Forum thread: where does the beta name go in a Go batch?**

**Question.** I translate whole technical manuals with the Claude Message Batches API in Go, and some answers need a very large `max_tokens`. I heard a beta raises the limit, but my code uses `anthropic.MessageBatchNewParams` on `client.Messages.Batches` and I can't work out where to name the beta. Does it go on each request?

**Accepted answer.** It goes on the batch, and you need a different service. Any batch that depends on a beta feature is sent through `client.Beta.Messages.Batches`, and every batch type is swapped for its twin with a `Beta` prefix. The struct that has the `Betas` field is `BetaMessageBatchNewParams`, the one describing the batch as a whole. `Betas` is a `[]anthropic.AnthropicBeta` slice that you fill in at creation time.

The beta you want is `output-300k-2026-03-24`. It raises the `max_tokens` cap to 300,000 for batches:

```go
// requests is a []anthropic.BetaMessageBatchNewParamsRequest
batch, err := client.Beta.Messages.Batches.New(ctx, anthropic.BetaMessageBatchNewParams{
    Betas:    []anthropic.AnthropicBeta{"output-300k-2026-03-24"},
    Requests: requests,
})
if err != nil {
    log.Fatal(err)
}
```

Check your model before relying on this. The higher cap holds only on supported models, and Claude Opus 5.6 and Claude Sonnet 5.6 are both outside that group.

**Reply from the asker.** My requests all say `claude-opus-5-6`. So adding the beta string isn't enough?

**Reply.** Correct. Claude Opus 5.6 isn't supported by this beta, so the requests that need up to 300,000 tokens have to name a supported model. Batches that use no beta feature can stay on `client.Messages.Batches` with the unprefixed types.